One enormous request handles everything in Kwame's insurance-quote prototype: sorting incoming messages, drafting replies and checking them. He suspects the job should be broken into steps, and his teammate argues for letting Claude decide the steps itself. Neither knows how to settle the question.

The "Agents and workflows" module of the Claude Academy course "Building with the Claude API" treats both approaches. After an introductory lesson, it covers three workflow patterns in "Parallelization workflows", "Chaining workflows" and "Routing workflows". Then come "Agents and tools" and "Environment inspection". The last lesson, "Workflows vs agents", takes up the comparison that Kwame and his teammate are debating.

This is the last subject module of the course. It ends with "Quiz on Agents and Workflows", after which come the Final Assessment and the completion badge.